No server-side total or checksum confirms that an export fetched everything, since list responses in Anthropic's Compliance API carry neither a checksum nor `total_count`. The exporter documents the run itself. It notes the cursor it started from, how many records it exported, and when it ran. It then adds two values from the end of the traversal: the terminal `last_id` and the `request-id` of the final page.